A thinking budget of 500 tokens is too small for the Claude Messages API, since the minimum is 1,024. A budget equal to `max_tokens` is also invalid, because the budget has to be lower to leave space for the answer. Both rules govern `budget_tokens`, which accompanies `"type": "enabled"` to activate extended thinking, the deprecated mode on models like Claude Opus 4.5. The smallest permitted `thinking` value looks like this:

```json
{"type": "enabled", "budget_tokens": 1024}
```